Claude Code 0.2.125 contained a breaking change for Amazon Bedrock users. A Bedrock ARN (Amazon Resource Name) passed to `ANTHROPIC_MODEL` or `ANTHROPIC_SMALL_FAST_MODEL` should no longer contain an escaped slash: `/` is written instead of `%2F`. Version 0.2.125 also removed `DEBUG=true` in favor of the setting below, which logs all requests.

```bash
ANTHROPIC_LOG=debug
```